An emergency physician opens the chart of a patient admitted overnight, and nothing in it shows that the patient is taking an experimental drug in a study. The NIH/FDA Phase 2 and 3 clinical trial protocol template, included with the clinical-trial-protocol skill in Anthropic's anthropics/healthcare repository, has a rule aimed at this gap. It says it is not acceptable for the case report form (CRF) to be the only record of a participant's inclusion in the study. Study participation should instead be captured in the participant's medical record. The template gives its reason plainly: anyone who accesses the patient's medical record should have adequate knowledge that the patient is participating in a clinical trial. This guidance appears in Section 10.1.9.1, "Data Collection and Management Responsibilities".